**Q: Design systems work on my personal Claude Max account, but at work (Enterprise) they don't. I assumed every paid plan had them switched on?**

The default differs by plan. Design systems, which let Claude apply your brand's colors, typography, components, and layouts to new designs and decks, are available in beta on Pro, Max, Team, and Enterprise. Pro, Max, and Team have them on by default. Enterprise has them off until an owner turns on Design systems in Organization settings > Artifacts, so ask one of your organization's owners to do that. Standalone Claude Design at claude.ai/design has its own separate setting, apart from the one under Organization settings > Artifacts.